Running a service desk means constantly opening new requests, reading the discussion on existing ones and changing them as work moves along. A help desk lead whose company uses eSentire Atlas wonders which of those chores she could handle from Claude.

atlasFindings, a Claude marketplace plugin for eSentire Atlas, lists acting on tickets as one of its purposes and provides six ticket tools:

- `create_ticket`
- `get_ticket`
- `get_ticket_comments`
- `get_ticket_options`
- `list_tickets`
- `update_ticket`

Going by the names, `create_ticket` corresponds to opening a request, `get_ticket_comments` to reading its discussion, and `update_ticket` to changing it. The other three, `list_tickets`, `get_ticket` and `get_ticket_options`, are named for listing tickets, fetching a single ticket and fetching ticket options. She can add atlasFindings through the "Add to Claude" link on its marketplace page.